**Q: How long can I forget about the CA I made for our Claude Enterprise MCP tunnel? And does each cluster need a fresh one?**

A certificate authority (CA) created for the "Your own CA" option lasts 5 years, but don't wait for the final day. Replace it more than 90 days before it expires.

You don't need a new CA per cluster. Reuse one that you already created for this option if two conditions hold: it is active on the tunnel, and the setup component hasn't refused it. Several clusters sharing one CA is an example. In that case, take its existing `ca.crt` and `ca.key` files, and skip both creating a CA and adding it to the tunnel. After setup, delete your working copy of `ca.key`.